**The `com.anthropic.claudefordesktop` preference domain**

`com.anthropic.claudefordesktop` is the domain from which Claude Desktop reads its preferences on macOS. Administrators on Team or Enterprise plans put their settings for this domain in configuration profiles and deploy those profiles with a mobile device management (MDM) tool such as Jamf Pro, Kandji or Microsoft Intune. A profile can target machines or user groups, and it lets the administrator manage Claude Desktop settings centrally without any action from the user.